Setting `prefix_mismatch_behavior` to `"error"` will not produce a failure when a conversation passes from Claude Sonnet 5.5 to Claude Haiku 5.5. The Claude API answers with 200, exactly as it does under `"drop_block"`, and leaves out the thinking blocks that Claude Haiku 5.5 cannot read. The same happens when the previous model was an Opus 5-series, Claude Fable or Claude Mythos model, or when Claude Haiku 5.5's own blocks go to a model unable to read them. With the beta header on, each drop is reported like this:

```
{"type": "thinking_dropped", "reason": "model_binding_mismatch", "path": ...}
```